One failing connector should not stop an owner from getting a report. If a connected tool errors out or returns no data, the problem is recorded and the work continues with the rest. All of the calls are sent simultaneously, as one parallel batch, and the choice of tool for each metric comes from the mapping in `reference/data_sources.md`. That is how data gathering works in report-builder, a skill from Anthropic's Small Business plugin.